**Quick check before I ship a Zoom Team Chat app: tokens come from `https://zoom.us/oauth/token`, correct?**

Correct. The quick production checklist in the team-chat skill of the partner-built Zoom plugin, kept in Anthropic's knowledge-work-plugins repository, tells you to confirm that exact address as the token endpoint. The same checklist has a second OAuth item: the authorize URL for user OAuth should be `https://zoom.us/oauth/authorize`. Compare your production configuration against both values:

```
Token endpoint:            https://zoom.us/oauth/token
User OAuth authorize URL:  https://zoom.us/oauth/authorize
```

Both addresses share the `https://zoom.us/oauth/` prefix and differ only in the final segment, `token` or `authorize`.